Claude Academy, Anthropic's free learning site at academy.claude.com, has material on five products. They are Claude, a thinking partner in conversation; Claude Cowork, for handing off tasks; Claude Code, for building software; Claude Tag, for team work delegated in Slack; and Claude Platform, for building Claude into one's own products. These five are grouped on the site under the heading "Go deeper with Claude".